Monitoring for a language-school lesson planner alerts on every failed Claude API call, and the developer assumes that a misconfigured retention option would trip it. It wouldn't, because a wrong data retention setting on a workspace returns no error. The product keeps schools that are eligible for zero data retention (ZDR) in one workspace and the rest in another, so someone has to look at both.

An organization admin opens the Data retention page in the Claude Console, at platform.claude.com/data-controls/retention. If a dropdown menu appears at the top, the admin selects each workspace there in turn. The workspace for schools that aren't eligible should show standard (30-day) data retention. The workspace for eligible schools should not have it. The admin does this before eligible traffic is moved.